Anthropic's launch note for search result content blocks, dated July 3, 2025, made two claims about this Claude API beta feature. First, the citations that Claude produced from tool-returned search results matched the citation quality of web search. Second, custom knowledge base applications no longer needed document workarounds in order to get citations. The feature let tools return results with proper source attribution, which Claude then cited automatically in its responses.